**I've spent all afternoon fighting with the columns in a DevExtreme grid in my Vue app, and the data binding is giving me trouble too. Does the Dx Devextreme plugin for Claude have anything for that?**

It does. The Dx Devextreme plugin, made by DevExpress, includes a skill called devextreme-datagrid that helps developers use the DevExtreme DataGrid component, also known by its identifier dxDataGrid. The skill is meant for questions on topics such as DataGrid configuration, columns and data binding, which matches both of the problems you describe. Vue is one of the five targets it supports, along with Angular, React, jQuery and ASP.NET Core Controls.